**Q: Which block types does a system message take in the Claude Go SDK v2, beta and non-beta?**

Outside beta, `SystemMessageParam.Content` is a `[]TextBlockParam`, so it holds text only. In beta, `BetaSystemMessageParam.Content` is a `[]BetaSystemMessageParamContentUnion`, which holds `text`, `tool_addition`, and `tool_removal` blocks.

This affects the `NewBetaSystemMessage` helper, which in v2 (the version that sends API version `2026-10-21`) takes blocks of that union type. A block that you used to make with `NewBetaTextBlock` has to be rewritten with the union's `OfText` field:

```go
// v1 block
anthropic.NewBetaTextBlock("Be brief.")

// v2 block
anthropic.BetaSystemMessageParamContentUnion{OfText: &anthropic.BetaTextBlockParam{Text: "Be brief."}}
```

`NewBetaUserMessage` isn't part of this change and works as it did in v1.